**Q: Finance question. We have committed spend and some prepaid usage credits on Claude Enterprise. Which pot does Claude Security draw from while the launch promotion is on, and what happens afterward?**

The promotional credits go first. Under the Claude Security launch offer, they are used before your organization's committed spend or usage credits, and they are kept separate from any prepaid usage credits you hold.

Regular charging begins once the promotional credits are used up or the offer ends on December 31, 2026. From that point, usage of Claude Security, which is in beta on Enterprise plans, is charged at direct token cost with no additional platform fee. The offer provides up to $25,000 in each of two consecutive months.